**Questions about server-side fallback errors**

Server-side fallback is a beta feature of the Claude API, enabled by the `fallbacks` parameter and the header `server-side-fallback-2026-07-01`, that retries refused requests on another model. The error messages quoted here are 400 `invalid_request_error` responses.

**I deploy on Microsoft Foundry. Why does my error mention Azure AI Foundry?**

Both names refer to the same platform. The message ``The `fallbacks` parameter is not supported for Azure AI Foundry requests.`` tells you that Microsoft Foundry doesn't offer server-side fallback. Handle refusals there with client-side fallback or a retry of your own.

**What does "Input tag 'fallback' found using 'type'" mean?**

The full pattern is:

```text
messages.{i}.content.{j}: Input tag 'fallback' found using 'type' does not match any of the expected tags: {tags}
```

Your message history includes a `fallback` block, and this particular request was sent with no `server-side-fallback` beta.

**Can I drop the beta on later turns?**

No. Send it with each request in the conversation, because the API rejects a `fallback` block in the history whenever the beta is absent.

**How do I learn which models I may list in `fallbacks`?**

Call `GET /v1/models/{model}` for the model you plan to request, with the `server-side-fallback` beta included, and read `allowed_fallback_models` in the result.

**My batch error names one request. Did the others go through?**

They did not. Batches don't accept `fallbacks`, and one request with the field gets the full batch rejected. The index and `custom_id` in the message show which request to fix. Remove the field, then use the procedure for retrying refused batch requests.